**Q: I'm using the tool runner in PHP for a long agent loop. Is there a way to ask it to compact before it goes on? And is that release worth upgrading to otherwise?**

The method is `compactBeforeNextTurn()`, which version 0.51.0 of the Anthropic PHP SDK (2026-09-22) added to the tool runner.

That version brought other additions for tool-heavy code. On the API side, it added support for inline tool definitions and MCP (Model Context Protocol) tool-list pinning (beta). On the PHP side, it added static `with()` constructors to discriminated unions, which are the types whose values can be one of several tagged variants. It was also the release that added support for `claude-opus-5-5`.